Which accounts are at risk this quarter, and what should be done about them? A user can put that question to Claude after connecting a Claude Marketplace plugin built around customer data. The same connection, its listing says, draws on live data to generate account briefs, dashboards, prep docs and summaries for QBRs, meaning quarterly business reviews. The plugin that offers these queries and documents is Cora.